**A report paused on Friday evening**

A job pauses a long Claude response on Friday at 18:00 and won't run again until Monday. By then the token has expired, as it lasts 24 hours, so the saved incomplete text matters: it helps when the turn must continue without a token. Had the job restarted on Saturday morning, it would have needed the request, the complete blocks, the last token and, if one existed, the newest `container` ID. These are the items to keep when using Resumable Messages, in beta on the Claude API under the `resumption-2026-10-08` header.